**Three reasons an inbox stays empty after approval**

A customer approves an app to bill their Claude organization and hears nothing from Anthropic. The app's back end may never have exchanged the code, and approval by itself sends no message. The customer may have been linked already, in which case approving again is silent. Or the organization may be one of those that receive no emails at all. When it is sent, the Linked billing linking email (Claude Platform, beta) contains a link to the customer's Linked platforms page, as unlinking emails do.